Owen, a developer, has an MCP server and several skills set up in Claude Desktop. He assumes his teammates get them automatically when they mention Claude in the team's Slack channel. He also notices that the channel's GitHub access doesn't appear in his own claude.ai list.

Two separate sets are involved. Claude Tag connectors, plugins, and skills are configured by an Owner or a Claude Tag admin and apply per scope, meaning a channel, a workspace, or the whole organization. They are distinct from the personal connectors, skills, or MCP servers a user sets up in their own claude.ai or Claude Desktop account.

So Owen's personal connectors are not part of the channel's configuration, and the channel's connectors are not listed among his personal ones in claude.ai. Shared access for the team has to be configured in Claude Tag.